**Which agent tools can tell Anthropic whose work they are doing?**

If you want a restriction or ban to be able to fall on one end customer instead of your whole organization, the agent tool you pick matters. Two tools can label their requests: the Claude Agent SDK and Claude Code accept the customer's user profile ID in a custom header named `anthropic-user-profile-id`. A third cannot, because Claude Managed Agents sessions disregard that header and leave usage unattributed. Your account team is the contact in two cases: end-customer work on Managed Agents, and Agent SDK or Claude Code use on Amazon Bedrock.